**Fields of the `clear_tool_uses_20250919` and `clear_thinking_20251015` edit entries**

In a response from Claude's beta Messages API, `context_management.applied_edits` lists the context management edits applied to the request. A `clear_tool_uses_20250919` entry carries `cleared_input_tokens`, the number of input tokens the edit cleared, and `cleared_tool_uses`, the number of tool uses cleared. A `clear_thinking_20251015` entry carries `cleared_input_tokens` and `cleared_thinking_turns`, the number of thinking turns cleared. The numbers below are illustrative.

```json
{
  "context_management": {
    "applied_edits": [
      {"type": "clear_tool_uses_20250919", "cleared_input_tokens": 4200, "cleared_tool_uses": 3},
      {"type": "clear_thinking_20251015", "cleared_input_tokens": 1800, "cleared_thinking_turns": 2}
    ]
  }
}
```